**Decoded token claims in the MCP Inspector TUI Auth tab**

Beyond the fields it shares with the web client's Connection Info panel, the **Auth** tab (`a`) in the MCP Inspector TUI decodes the OAuth access token and lists its claims: issuer, audience, subject, scopes, and the issued-at and expiry times, both expressed relative to now. The claims are decoded only. They are unverified, so what the tab displays does not prove that the token is valid.